# Design note: how an LLM gateway should treat Claude Code traffic

This note records the protocol behavior that any gateway product must show when it forwards Claude Code requests to a model provider.

**API format.** The gateway has to accept one of the API formats that Claude Code supports. Most gateways serve the Anthropic Messages API at `POST /v1/messages`, and the rollout steps for Claude Code assume that format.

**Headers and body.** The `anthropic-beta` header, the `anthropic-version` header, and the request body pass through unchanged in both directions. Each of them is tied to Claude Code functionality that breaks when it is missing.

**Streaming.** Responses travel as server-sent events. The gateway relays every event as it arrives, keep-alive pings included, and does not buffer the whole response before sending it on.

**Errors.** Upstream errors return to Claude Code unmodified. Claude Code recovers from errors automatically by matching on their wording, so a gateway that wraps them in its own envelope breaks that recovery. One exception exists: an envelope works if its message carries one of the `capability_rejected:` tokens that a Claude apps gateway substitutes for cloud providers' error wording.

**Model list (optional).** A gateway may also serve `GET /v1/models`. When it does, Claude Code can use model discovery to populate its model picker from the gateway. This endpoint is not a requirement for the rollout.

| Behavior | Status |
| :- | :- |
| Accept a supported API format | Required |
| Forward `anthropic-beta`, `anthropic-version`, and the body unchanged | Required |
| Stream events and pings without buffering | Required |
| Return upstream errors unmodified | Required |
| Serve `GET /v1/models` | Optional |